**What connecting IFTTT to Claude enables**

The IFTTT integration for Claude covers three kinds of work, according to its Claude marketplace listing. Once IFTTT is connected, Claude can run actions, it can query data, and it can manage the user's automations. The listing gives the reach of these abilities as 1,000+ services. All three depend on the user first connecting IFTTT to Claude.